Priya maintains a Model Context Protocol (MCP) server for a logistics company. Her questions about tokens and permissions are scattered across chats with a client developer, a contact at an identity-provider vendor, and a security colleague, and none of them sees what the others said. She wants one place where all three kinds of people meet.

That place is the MCP Authorization Interest Group (Auth IG). It is an Interest Group and the single chartered venue for MCP authorization work, and it brings together MCP implementers, identity-provider vendors, and security practitioners. Participation is open to anyone, with no formal membership or approval step. Priya joins the `#auth-ig` channel on the MCP Contributors Discord and starts or joins a thread for her topic.